**Q: Auto mode, bypass permissions, skip approvals. Which admin keys control these in Claude Desktop on 3P?**

Permission modes in Claude Desktop on 3P (third-party) are managed with five Capabilities keys. Three concern Auto mode: `autoModeEnabled` ("Allow Auto mode"), `autoModeClassifierModel` ("Auto mode classifier model") and `autoModeRules` ("Auto mode rules"). The other two are `disableBypassPermissionsMode` ("Disable bypass permissions mode") and `skipApprovalsEnabled` (Allow "Skip all approvals" mode).

Watch the direction of the wording, since the bypass key is named as a "disable" setting while `autoModeEnabled` and `skipApprovalsEnabled` are named as "allow" settings. All five also work with the Admin Console, alongside an MDM profile, the local configuration file or a bootstrap server unless a key's label says otherwise.